The CSV fallback in the canva-creator skill of Anthropic's small-business plugin covers users who lack HubSpot Marketing Hub Professional and so cannot use HubSpot social staging. Claude is told to export a scheduling CSV that the user can import into Buffer, Later or a scheduler of their choice. The column headers and an example row look like this:

```
Date,Time,Channel,Caption,ImageURL,Status
2026-06-03,10:00 AM CDT,Instagram,"Summer Sale: 30% off candles ☀️ ...",https://canva.com/export/...,Scheduled
```